When a Claude Tag channel's **Add managers** list won't add or remove anyone and displays a notice pointing to the Roles page, the permissions of the channel manager role were altered there. Nothing is lost, as the group and its members remain. Giving Enterprise plan channel managers additional rights calls for creating a separate role rather than editing this one, which must also stay assigned to its Slack channel. Recovery means returning the role to exactly one permission, **Claude Tag channel setup**.